Handling files, sessions and artboards accounts for seven of the tools that Claude can use with one design plugin in the Claude marketplace. For artboards, the names are `create_artboard`, `get_artboards` and `finish_artboard`. For files, they are `list_files`, `open_file` and `close_file`, and the session tool is `finish_session`. All seven appear in the tool list of Wonder, the plugin that connects Claude to a design canvas built on HTML and CSS.